While trying out a ticketing demo, a venue operations lead asks the assistant to release sixty held seats, sees the preview, types "Good — apply the release.", and finds that nothing has gone on sale. This is the default behavior of the merchant portal in ACME Tickets, the entertainment demo in the anthropics/commerce-agents repository. A staged change, meaning one that has been prepared and shown on a preview card, is applied only by that card's button. Asking in chat to apply it changes nothing until the change is approved on its card. He has two ways forward. He can press the button on the preview card, or he can run the demo with this setting, which lets an approval given in chat apply the change:

```bash
MERCHANT_REQUIRE_HOST_APPROVAL=0
```